**Where a finished earnings preview is saved**

A finished earnings preview reaches the user as one HTML file in the current working directory, named with the company's ticker and a date in the pattern `earnings-preview-[TICKER]-YYYY-MM-DD.html`. Once it is written, the command `open earnings-preview-[TICKER]-YYYY-MM-DD.html` brings it up in the browser, and the user receives confirmation that the file exists together with a summary of the main findings. This sequence is Phase 8 (Output) of the instructions that Claude follows in earnings-preview-single, a skill in the partner-built S&P Global plugin in anthropics/financial-services.